The scope of a key determines whether it can call `/v1/organizations/usage_report/messages` or `/v1/organizations/cost_report` on Claude Platform. An organization-scoped personal or service account key is accepted, and it carries whatever permissions its user or service account holds. Any key limited to one workspace, a workspace key included, will not work. This rule applies to the legacy Usage and Cost API, the name for those two Admin API endpoints.